Mei, a data scientist, asks Claude Code to train a model and copy the results to her team's cloud bucket. She runs it without routine permission prompts. The training finishes in her project folder, but the upload is blocked, even though the whole team writes to that bucket daily.

This is the default behavior of auto mode in Claude Code. Auto mode sends tool calls through a classifier that blocks actions it judges to be aimed outside her environment, and by default that classifier trusts only two things: the working directory and the current repo's configured remotes. Writing to a team cloud bucket, or pushing to the company's source-control org, stays blocked until the destination is added to `autoMode.environment`. Mei adds the bucket there in her personal `~/.claude/settings.json`, or an administrator adds it in managed settings for all developers.